**Q: Can Claude post a weekly recap in our Slack channel automatically? How do I set that up?**

Yes, with a routine. In Claude Tag, routines are scheduled jobs that Claude runs in a Slack channel, and you create one in plain language by naming the schedule and what the post should contain:

```text
@Claude every Friday at 3pm, post a summary of this week's requests: how many, top themes, and anything still unrouted.
```

Because both the timing and the contents are spelled out, Claude posts the same shape every week and you can compare it to last week's. Asking for anything still unrouted also gives you a sweep for dropped requests rather than only a recap.